**Rewriting our client for an on-prem Claude Managed Agents server: how much work is it?**

*My manager budgeted a sprint to port our API layer. I figured a self-hosted server would have its own endpoints and error shapes. Also, where do we sign up?*

The protocol layer carries over. A self-hosted Claude Managed Agents server uses the routes, event stream, and error format of the hosted Claude Managed Agents service, so the SDK works against both. Spend the sprint checking features instead: some hosted features aren't available, some need a server setting first, and some behave differently. Features such as web tools and fast mode also depend on the inference provider that your server uses.

To request access, contact your Anthropic account team.